**Q: Does picking Hosted on Anthropic in Microsoft Foundry unlock Claude Managed Agents and the Models API?**

It doesn't. Some things are missing from Claude in Microsoft Foundry under both hosting options, Azure and Anthropic. These include Claude Managed Agents, the Models API, the Message Batches API, the Admin API, the Compliance API, and the Advisor tool. Anthropic hosting adds a different group of features that Azure hosting lacks, such as code execution, Agent Skills, and the Files API.

Most other Claude features are supported on Foundry. To confirm a specific one, open that feature's page in Anthropic's documentation and read its **Availability** section, which shows whether Foundry supports the feature and with which hosting option.